# Worked example: setting inference geos and checking the response

An administrator uses the Claude API's Update Workspace endpoint to let a workspace use every inference geo, with `"global"` as the default. An inference geo is either `"global"` or `"us"`. The request's `data_residency` object accepts two fields: `allowed_inference_geos`, which is a list of geos or the string `"unrestricted"`, and `default_inference_geo`, which applies when a request omits the parameter.

```bash
curl https://api.anthropic.com/v1/organizations/workspaces/$WORKSPACE_ID \
    -H 'Content-Type: application/json' \
    -H 'anthropic-version: 2026-10-21' \
    -H "Authorization: Bearer $ANTHROPIC_API_KEY" \
    -d '{
          "data_residency": {
            "allowed_inference_geos": "unrestricted",
            "default_inference_geo": "global"
          }
        }'
```

Had the administrator sent a list, the default would need to be a member of that list. With `"unrestricted"` that rule does not apply.

Success is HTTP 200 with a Workspace object. In Anthropic's example response its fields are `id`, `type`, `name`, `display_color`, `tags`, `data_residency`, `external_key_id`, `user_profile_id`, `compartment_id`, `created_at` and `archived_at`. The residency part there looks like this:

```json
"data_residency": {
  "allowed_inference_geos": "unrestricted",
  "default_inference_geo": "global",
  "workspace_geo": "us"
}
```

The response shows three fields where the request had two. The third, `workspace_geo`, is `"us"` in the example and is not listed among the update's `data_residency` parameters, so the administrator leaves it out of request bodies.

To confirm that the right object came back, the administrator looks for `"type": "workspace"` and compares `id` with the one in the path. The example's IDs are easy to tell apart by prefix: `wrkspc_` for the workspace, `ekey_` for the customer-managed encryption key configuration and `uprof_` for the user profile.